Rerunning a job that fills a Claude Enterprise group does not quietly skip people it handled the first time: adding someone who is already in the group returns 400. That status also appears when the group is a `scim` group, whose members are managed in the identity provider. A person who has not joined any of the enterprise's organizations produces a 404 instead. These are error responses of the Admin API endpoint `POST /v1/organizations/rbac_groups/{rbac_group_id}/members`.